**Overriding config for one mouse action**

Config overrides for mouse actions in the beta Messages API's computer toolset are defined action by action, each in its own object. Overrides for `right_click` use `BetaComputerRightClickConfig`, and those for `middle_click` use `BetaComputerMiddleClickConfig`. Cursor movement with `mouse_move` has `BetaComputerMouseMoveConfig`. The press action `left_mouse_down` and the release action `left_mouse_up` are covered separately in the Claude API reference, by `BetaComputerLeftMouseDownConfig` and `BetaComputerLeftMouseUpConfig` respectively.

```
BetaComputerMouseMoveConfig object
  `mouse_move`'s config overrides.
```